**Predict the output: two Claude moderation loops in Python**

Anthropic's examples offer two moderation functions with the same inputs, a message and the unsafe categories. `moderate_message` requests a Boolean `"violation"` from Claude, and `assess_risk_level` requests a numeric `"risk_level"`. In the excerpts below, `assessment` is Claude's parsed JSON reply.

```python
# A: moderate_message, then its loop
contains_violation = assessment["violation"]
violated_categories = assessment.get("categories", []) if contains_violation else []
explanation = assessment.get("explanation") if contains_violation else None

if violation:  # contains_violation, as returned
    print(f"Violated Categories: {', '.join(violated_categories)}")
    print(f"Explanation: {explanation}")
else:
    print("No issues detected.")

# B: assess_risk_level, then its loop
risk_level = assessment["risk_level"]
violated_categories = assessment["categories"]
explanation = assessment.get("explanation")

print(f"Risk Level: {risk_level}")
if violated_categories:
    print(f"Violated Categories: {', '.join(violated_categories)}")
if explanation:
    print(f"Explanation: {explanation}")
```

The replies in these questions are made up for practice.

**1. A receives `{"violation": false}`.** It prints "No issues detected." The missing `categories` key does no harm, because A substitutes an empty list when there is no violation.

**2. B receives `{"risk_level": 0, "categories": []}`.** It prints only `Risk Level: 0`. The level always appears, while categories and explanation appear only when present. The absent explanation is expected, since B's prompt wants one only when the risk level is greater than 0. A's prompt wants one only for a violation.

**3. B receives `{"risk_level": 0}`.** No risk level prints. B indexes `assessment["categories"]` directly, so Python raises `KeyError`.

**4. The `explanation` field is removed from A's prompt, and A receives `{"violation": true, "categories": ["Hate"]}`.** It prints `Violated Categories: Hate` and then `Explanation: None`. Removing the field reduces output tokens, and that print line should be removed with it.